`client.Beta.Organization.Workspaces` is the beta service for an organization's workspaces in the Anthropic Go SDK. Five methods sit directly on it: `New`, `Get`, `Update`, `List` and `Archive`. Three sub-services are nested below it: `RateLimits`, `Members` and `ServiceAccounts`. The `New` method creates a workspace by sending POST /v1/organizations/workspaces with an `anthropic.BetaOrganizationWorkspaceNewParams` value, and it returns a `*anthropic.BetaWorkspace`.

```go
client.Beta.Organization.Workspaces.New(ctx context.Context, params anthropic.BetaOrganizationWorkspaceNewParams) (*anthropic.BetaWorkspace, error)
```